Scratch files in a Claude Code background session have a designated home where Claude's `Write` and `Edit` calls go through without a permission prompt. That location is the `tmp` folder under the session's own `~/.claude/jobs/<id>` directory. Claude Code exposes the directory through `CLAUDE_JOB_DIR`, which it sets for every background session and which the session's shell commands inherit. Deleting the session removes the directory, so files stored there don't outlive it.

```bash
ls "$CLAUDE_JOB_DIR/tmp"
```